**Q: In Python, how should the calling code for a back-and-forth chat with Claude look? Do I make a new list every turn?**

No, use one list for the whole conversation. Start with an empty list and pass that same list to a helper function each time the user writes:

```python
history = []

ask(history, "My rain jacket from order 4821 was delivered on November 2. "
             "It's unworn, but a size too small.")
response = ask(history, "Can I still return it?")
```

The `ask` function is one that your app defines. It saves the messages in `history`, including Claude's whole reply, and sends Claude the entire list. The Claude API doesn't remember earlier messages, so reusing `history` is what lets Claude understand that "it" in the second call means the rain jacket.